# Questions and Answers on Claude's Memory Defaults and Limits

These answers follow Anthropic's August 25, 2026 announcement about the memory Claude uses in chat and in Claude Cowork.

**Does a user on an individual plan have to switch memory on?**
No. Free, Pro, Max and Ultra plans have memory on by default across web, desktop and mobile. People on iOS and Android need the latest version of the mobile app for the most recent updates.

**Does that default cover sensitive subjects?**
It does not, because saving sensitive topics is off by default. Unless the user opts in, Claude keeps personal or sensitive matters out of memory, among them health, race, ethnicity, religious beliefs, politics, gender identity and similar areas.

**How does a user know when a sensitive topic has been saved?**
Once "include sensitive topics in memory" is turned on, a notice appears each time Claude saves something on one of those topics.

**Will turning the setting on capture earlier conversations?**
No. Claude saves sensitive topics from that point forward, and anything from before is not saved retroactively.

**Is there anything the setting cannot unlock?**
Yes. To protect users' safety and privacy, Anthropic says, Claude does not store certain information even with sensitive topics on. This includes criminal history, immigration status, sensitive identification numbers (SSN, government ID numbers, etc.), and anything that violates Anthropic's Acceptable Use Policy (AUP).

**What happens when memory cannot take such information?**
Claude informs the user that it is unable to update memory to include it.